An intervention specialist gives a quiz in which one wrong option was written for students with a particular misconception. Nobody picks it. The students she expected to catch chose something else, and her notes say nothing about that response.

Gate B of Anthropic's k12-check-for-understanding skill is meant to prevent this. A distractor is a wrong choice designed to reveal a specific error, and the teacher's interpretation guide has rows linking responses to the errors behind them. Gate B asks whether the error each distractor is meant to reveal actually produces that choice.

The skill calls it the reverse of Gate A, which tests for exactly one defensible answer. Its reasoning is that a distractor no described reasoning reaches is unpickable, and the student it was written for lands on another choice with no row waiting in the guide.